**Did the summary call really consume nothing?**

*Top-level `input_tokens` and `output_tokens` both came back as 0 on a compaction response. Surely tokens were processed. Bug?*

Not a bug; the counts sit one level deeper. On-demand compaction, a beta Claude API feature using the `compact-2026-09-04` header, reports the summarization call's tokens under `usage.iterations`, in an entry whose `type` is `"compaction"`. An example response from `claude-opus-5-6` summarizing a three-message conversation shows this:

```json
"usage": {
  "input_tokens": 0,
  "output_tokens": 0,
  "iterations": [{ "type": "compaction", "input_tokens": 144, "output_tokens": 276 }]
}
```

That call read 144 input tokens and produced 276 output tokens while both top-level fields stayed at 0. Code that tracks usage should look for the `"compaction"` entry in `iterations` on these responses.